# What a date suffix does and doesn't tell you

Most tools that Anthropic provides on the Claude API have a `type` ending in `_YYYYMMDD`. Anthropic issues a new suffix when a tool's behavior, schema or model support changes, and it keeps earlier versions available so that existing integrations continue to work. The date alone doesn't say how two types relate, as four tools illustrate.

The text editor's dates track model generations. A request aimed at Claude 4 or a later model uses `text_editor_20250728`, and one aimed at an earlier model uses `text_editor_20250124`.

Computer use shows succession. `computer_toolset_20260801` is stable and needs no beta header. It follows the beta types `computer_20251124` and `computer_20250124`, which take the headers `computer-use-2025-11-24` and `computer-use-2025-01-24` and are available on the models listed for them. Browser use has no predecessor: `browser_toolset_20260801` is its first version, also without a header.

Tool search has two types with one date, `tool_search_tool_regex_20251119` and `tool_search_tool_bm25_20251119`. They are variants, two algorithms released side by side with neither replacing the other. The undated forms `tool_search_tool_regex` and `tool_search_tool_bm25` resolve to the latest dated version.

The MCP connector has no date at all. Its type is `mcp_toolset`, and its version travels in the `anthropic-beta` header as `mcp-client-2026-11-21`, `mcp-client-2026-09-15` or `mcp-client-2025-11-20`, whichever the platform accepts.

Model support varies by tool and by tool version. For web search and code execution, a program can check it through the Models API.